**Untracked bundling**

Untracked bundling is stacking several unrelated edits into one round of hill-climbing a Claude-powered app on an eval. If the round helps, the useful part is unknown, and if it hurts, so is the part to revert. The alternative is one hypothesis per round about why cases fail, whose patch may still touch several places. The idea also has to be big enough to measure. A change whose best-case gain lies inside the eval's noise floor gets kept or reverted largely by chance, and a series of those burns full passes while teaching nothing.